Parallel tool use is the Claude Platform term for Claude calling several tools in one response. A response is therefore not limited to a single tool call. With custom tools, which you define and your own code runs, this means that one response may contain several call requests, for instance a weather lookup together with a time-zone lookup, and your code runs them and returns the results.